Tinyphone, the Claude marketplace plugin that keeps only chosen apps on a kid's or a parent's iPhone, is free for one phone, according to its listing. Tinyphone Pro is the paid version, and it is bought with a single payment. A user needs Pro in two cases: to have more phones, and to have modes of their own.